**Q: My understanding is that the variance-analysis skill in Anthropic's finance plugin wants short explanations, just a few sentences each. Right?**

That's right. Its quality checklist asks for narratives that are concise, meaning 2-4 sentences and "not a paragraph of filler." Brevity is one of six criteria. A good narrative is also specific, naming the actual driver instead of saying "higher than expected." It is quantified, with the dollar and percentage impact of each driver. It is causal, explaining why the variance happened and not only what happened. It is forward-looking, stating whether the variance is expected to continue. Finally, it is actionable, identifying any required follow-up or decision.